"Where do I create the token that lets each tutoring session save its notes?" asks a developer whose language-learning app runs an agent's tools in the company's own containers. She has searched the Console for a button and is about to write a token generator.

No generator is needed. In Claude Managed Agents (beta) self-hosted sandboxes, a worker claims a work item from Anthropic's queue, and Anthropic issues a `secret` on that claimed item. Its environment variable is `ANTHROPIC_WORK_SECRET`. The developer never creates it.

The secret is per session and does two jobs: it posts that session's events, and it reads and writes the memory stores attached to that session. Memory stores are Anthropic-hosted data that the Python, TypeScript or Go `EnvironmentWorker` copies into the sandbox and syncs back. The credential generated in the Console is a different one, the environment key.